**Small typo in the first user message, five turns into a tool runner session. Harmless to fix it in place?**

It can break the next call. On Claude models with preserved thinking, editing an earlier message invalidates the thinking blocks that come after the edited point. Editing the system prompt or the tools has the same effect. The next request from the beta SDK tool runner can then come back with a 400 error.

Checking your request for a thinking setting won't tell you that you're safe, because the error can occur even if you never asked for thinking. Leave the sent message as it is. Depending on your SDK, you can append a new message with the correction.